**Nuclear morphology features in Pathology Explorer**

`mean_area_{cell_type}`, `mean_circularity_{cell_type}` and `mean_perimeter_{cell_type}` are the three morphological features of the nucleus that Owkin's Pathology Explorer provides to Claude through the Owkin connector. They give the average area, the average circularity and the average perimeter of the nuclei of the specified cell type in the slides. Pathology Explorer supplies all three for each cell type: lymphocytes, neutrophils, plasmocytes, fibroblasts, eosinophils and cancer cells.